An alert in a daily-horoscope app is meant to fire whenever a Claude reply comes back marked `truncated` or carrying an `exception` value. It has been silent for as long as anyone remembers, and the on-call engineer has taken that as proof of perfect health.

The silence proves nothing. `exception` and `truncated` were legacy values in Claude API responses, and API version `2023-06-01` removed both. The alert was written for the initial release, `2023-01-01`, but the app's `anthropic-version` header now names `2023-06-01`, so the values that the alert watches for are not in the responses it inspects.

The engineer should delete both checks, along with any type definitions and test fixtures that mention them, and rebuild the monitoring on response fields and errors that are documented for the API version the app actually sends.